**What the response body must contain for MCP Registry HTTP login**

A trailing newline or some surrounding spaces in the verification response do no harm, because the official MCP Registry (currently in preview) strips them, and they are not a cause of signature mismatches. Changing or line-wrapping the public key is a different matter and should be avoided. A successful status is not enough either: a `200 OK` whose body is an HTML error page is rejected. The Registry expects at most 4096 bytes containing the proof record, `v=MCPv1; k=...; p=...`, as printed by `mcp-publisher login http` and served from `/.well-known/mcp-registry-auth`.